A workspace administrator at an architecture practice has spent time deciding who can see and edit which projects in Hive. A junior designer asks to connect Claude to the workspace. The administrator has two questions: will her access settings still apply, and how does the designer sign in?

The marketplace listing for the Hive plugin for Claude answers both in one sentence: "Hive respects your existing workspace permissions and authenticates through your Hive account."

According to that listing, then, the permissions already in place for the designer are respected when Claude finds or updates projects, actions, comments, approvals and other records through the plugin. Authentication, the step that establishes who the user is, goes through the designer's Hive account. The designer starts the connection by selecting "Add to Claude" at claude.com/marketplace/plugins/hive.